**Q: I assumed the JupiterOne connector for Claude could only make new dashboards, with no tool for fetching or updating them. Is that so?**

That is mistaken. The JupiterOne connector for Claude provides five dashboard tools, and only two of them are named for creation: `create-dashboard` and `create-dashboard-widget`. A third, `update-dashboard`, is named for updating, and the last two, `get-dashboards` and `get-dashboard-details`, are named for retrieval. The connector's Claude marketplace listing says that you can both build and manage dashboards in natural language. It also states that every action the connector takes runs with your existing JupiterOne user permissions.